# Tool use in the Claude API: the reminder project

Claude Academy's course "Building with the Claude API" teaches tool use through a practical project in which Claude learns to set reminders for future dates. The target behavior fits in a two-line exchange. A user types, "Set a reminder for my doctor's appointment. It's a week from Thursday," and Claude answers, "OK, I will remind you."

The request sounds simple, but Claude cannot fulfil it unaided. It needs custom tools, which are capabilities that the developer builds and makes available for Claude to call. The course estimates that a goal like this one takes 3 to 4 custom tools. The project itself builds three, and each one answers a separate limitation that the course attributes to Claude in general, without tying it to a particular model version:

| Limitation | Custom tool |
|---|---|
| Limited time awareness | Get the current date time |
| Date calculation issues | Add duration to date time |
| No reminder capability | Set a reminder |

The one-to-one pairing in the table reflects the idea behind the project. Each limitation is a gap between what Claude can do naturally and what the reminder system requires, and a tool is the bridge across that gap. The course presents this as a key principle of working with AI: when the model has a limitation, the developer extends its capabilities through tools and does not try to work around the limitation in the prompt. In the reminder project, that means the developer's effort goes into building the three tools, and the user keeps speaking in ordinary phrases such as "a week from Thursday."